**Is chatting with an agent in the self-hosted Claude Managed Agents console one step, or do I have to set things up first?**

It takes three stages in the console, the server's browser interface.

First, make the agent: choose **Agents** in the sidebar, click **Create agent**, pick a starting point such as **Blank agent**, type a name, and click **Create agent** again.

Second, open a session: on the agent's page, click **Start session**, select an environment, and click **Create session**. Choose one that a worker is polling, because a blank agent's built-in tools run on a worker.

Third, type your message in the box at the bottom of the session's page and send it.